A volunteer who runs the video archive for a community choir keeps an index of Zoom rehearsal recordings. When a director removes one, she wants the index to show whether it merely went to the bin or is gone for good.

Zoom distinguishes those two cases with separate webhook events, the notifications it sends when an action occurs. According to the webhooks reference in the Zoom plugin, a partner-built Claude plugin in anthropics/knowledge-work-plugins, `recording.trashed` means that a recording was moved to the trash, while `recording.deleted` means that it was permanently deleted.

Her index therefore needs two rules. On `recording.trashed`, it labels the rehearsal as in the trash. On `recording.deleted`, it labels the rehearsal as permanently deleted. Treating both names as the same removal would hide the difference that she wants to see.